# Troubleshooting: a Claude Code feature is missing or does nothing

**`/schedule` returns "not available".**
`/schedule` creates jobs that run in the cloud and keep working with your laptop closed, unlike local `/loop` tasks. These jobs are off by default and can be disabled by organization policy. Your admin has likely not enabled them for the workspace.

**`/remote-control` returns "not available".**
The command lets a phone or the web control a local session. Remote control is off by default too, and policy may disable it. Where it is allowed, `/config` has a setting named "Enable Remote Control for all sessions".

**The mobile app cannot spawn a new local session.**
That ability comes from the shell command `claude remote-control`. Check two conditions: the CLI must be v2.1.51 or later, and the plan must be Pro, Max, Ultra, Team or Enterprise.

**Dictation does not start.**
Confirm that you are using the method for your platform:

| Platform | Method |
| --- | --- |
| CLI | Run `/voice`, then hold the space bar |
| Desktop | Press the voice button (microphone icon) |
| iOS | Enable dictation in system settings |
| macOS native | Hit fn twice for system dictation in any terminal |

Voice in Claude Code is another capability that is off by default and subject to organization policy.

**Shift+Enter does not add a newline.**
Run `/terminal-setup`, which enables it in IDE terminals, Warp and Alacritty. Apple Terminal is not supported by that command. If you are considering a different terminal, the Claude Code team's recommendation is Ghostty, for its synchronized rendering and 24-bit color.

For any of these symptoms, `/help` lists what your session actually offers.